`pickPrimarySkill` chooses the lead skill in the example `zoom-general` router of the partner-built Zoom plugin in anthropics/knowledge-work-plugins. It takes the boolean keyword signals `s` and tests the SDK intents before anything else. A code comment calls these checks hard guardrails, whose aim is that SDK embed and custom-video requests do not fall back to REST. The first matching line returns.

```ts
function pickPrimarySkill(s: Signals): SkillId {
  // Hard guardrails: SDK embed/custom-video requests should not fall back to REST.
  if (s.meetingCustomUi) return 'zoom-meeting-sdk-web-component-view';
  if (s.meetingEmbed && !s.customVideo) return 'zoom-meeting-sdk-web';
  if (s.meetingEmbed) return 'zoom-meeting-sdk';
  if (s.customVideo && !s.meetingEmbed) return 'zoom-video-sdk-web';
  if (s.customVideo) return 'zoom-video-sdk';
```